**Telling a user how long eval rounds will take**

A user planning several rounds of improvement on a Claude API app will want to know the duration of each run of the eval. A guessed number is not acceptable for that plan. Launch an actual run, time it from beginning to end, and scale the observed duration to the work planned. The quantity found this way is the measured wall-clock time of an eval pass.